**Reasoning draws from the same pool**

A supply planner for a bakery chain gives Claude Opus 5.6 a token allowance for each weekly ordering run. The developer sized it for tool calls and the written plan, assuming that the model's reasoning was outside the count. Late in each run the model reasons noticeably less.

Thinking is inside the count. A task budget (`output_config.task_budget`, beta on the Claude Messages API with the `task-budgets-2026-03-13` header) covers thinking, tool calls, tool results and output across the agentic loop. Adaptive thinking, where Claude determines when and how much to use extended thinking, therefore scales down on Claude Opus 5.6 as the budget depletes.

To size the budget with reasoning included, measure sample runs without a budget: sum `usage.output_tokens`, which includes thinking, across the loop's requests and add the tool-result tokens.